A bicycle-repair chatbot is being migrated to a current Claude model on a tight schedule. The developer made a light, mechanical pass over the prompt before comparing model and effort settings, and he would like to treat that pass as enough to make the cheaper settings work.

No measurement supports that yet. The measured rescue of a cheaper cell (one model × effort combination), from 0.64 to 0.98 for the mid tier at low effort, followed a round-3 cleanup driven by transcripts. Whether the lighter audit done before the grid recovers such cells by itself is untested. An earlier program hints that it recovers much of the gap, since audited cells scored far above swap-only cells on the same eval, but that evidence is suggestive only. He should still hillclimb the prompt on the frozen model and then re-probe one cheaper cell.